Claude Desktop on third-party (3P), which runs inference through an organization-configured provider, supports both extensions and coding features. Its connectors and extensions include the Microsoft 365 and GitHub connectors, local MCP (Model Context Protocol), remote MCP, skills, plugins and hooks, and plugin marketplaces. Its Code features include Code itself, Auto mode in Code, Fast mode in Code, SSH remote Code sessions and the iOS Simulator.